**Twenty minutes in and our EFS bucket still isn't `active`. Did I break something?**

Probably not yet. After a platform saves buckets and keys through the data controls API for Enterprise Frontier Safeguards (EFS, beta) on Claude models on Google Cloud, Anthropic checks each one, and that usually takes about half an hour. Follow progress in Python by retrieving the settings for the project that calls Claude:

```python
client = anthropic.Anthropic()

controls = client.beta.organization.providers.google.projects.data_controls.retrieve(
    "123456789012"
)

print(controls)
```

Repeat until every bucket and key has the status `active`. A failed check is reported in the response, which names the problem; fix that and save the settings again with `data_controls.update`. If retrieval returns a 401 while you wait, the short-lived admin token needs to be exported again.